An account executive is about to add phone numbers to a batch of contacts, and she isn't sure how much of her team's allowance is left this late in the quarter.

She is working in Claude with the FullEnrich plugin, where enrichment, reverse email lookup and search exports all consume credits. The tool for her question is `get_credits`, and FullEnrich's Claude marketplace listing says to use it to check the balance before a paid action.

The tool has a limit that she should keep in mind. In the listing's words, "It returns a balance, not a cost estimate." After the call she will know how many credits remain, but `get_credits` will not tell her how many the planned enrichment is going to use.